Monday morning, and Femi, who sells commercial kitchen equipment, suspects that several restaurant owners he spoke to have stopped answering. He wants to find them and line up follow-ups without clicking through record after record. His company tracks these prospective buyers, called leads, in the Supersei sales CRM, and he has added the Supersei CRM connector to Claude. He can ask in plain language: "Find my leads that have gone quiet." From there he can have Claude open one lead's full timeline, add a note and schedule a follow-up task. The same connector lets Claude create or update leads with his company's custom fields, assign owners, and move pipeline stages, the steps a deal passes through. Claude does this work with exactly Femi's Supersei permissions.